**Q: I run a small business. I figured Claude Duet was only for personal stuff like email and meetings. Is that so?**

It goes further than that. Claude Duet, the proactive agent that Anthropic offers as a research preview, also takes on some of the work of running a business. Anthropic gives three examples. It can find unpaid invoices and draft the reminders for them. It can prepare payroll, which then comes to you for review. It can get contracts ready to send. These are drafting and preparation steps, and Claude Duet asks you before sensitive operations like sending messages or paying.